**When an attached file has no identifier**

Some documents attached to a forecasting run come without any identifier of their own, yet facts drawn from them still need an inline citation. The file's path fills that role, written as `[URL sources/docs/<name>]`, which points into the folder where the run keeps its papers, protocols and regulatory documents. Anthropic's Clinical Trial Forecast skill, in the anthropics/life-sciences repository, defines this convention in reference/sources.md.